`github_username`, `granted_scopes` and `token_fingerprint_sha256` are optional, nullable string fields of `github_token_import`, the Claude Compliance API activity for an attempt to import a personal GitHub access token for Claude Code. `github_username` is the GitHub username the imported token authenticates as, when known. `granted_scopes` is a string with the scopes granted to the token, when available. `token_fingerprint_sha256` is defined in the schema of `GET /v1/compliance/activities` but is not populated.